Self-hosted Managed Agents under Legacy ZDR is the single arrangement in which Claude Managed Agents webhooks qualify for zero data retention (ZDR); otherwise they are not eligible. A session holds state, and its transcript is kept until you remove it. Two platforms offer the webhooks, Claude Platform on AWS and the Claude API, both at beta status, and the beta header's value is `managed-agents-2026-04-01`.